**Q: I assume only the engineers at Mid-Ohio Food Collective actually build anything with Claude. True?**

Not so. Anthropic's case study on Mid-Ohio Food Collective gives two examples from other roles. A member of the technical support team, working with Claude through Slack, had her first pull request (a proposed code change submitted for review) go into production in under 12 hours. Separately, a business analyst's visit to a food bank became a working prototype over one weekend. That project started with a Claude voice mode conversation on his drive home. Engineers still control what gets merged: a human engineer's approval is required for every merge.